`unavailable` is a `cache_miss_reason` type in Claude API cache diagnostics meaning that diagnostic information was not available for the request, which was still processed normally. It includes the case where `model`, `system` and `tools` match but another prompt-affecting parameter differs: `tool_choice`, `thinking`, `context_management`, `output_config`, `output_format`, or the set of active `anthropic-beta` headers. It also covers very long conversations where the divergence lies beyond the comparison horizon.